A developer who turns on context editing or server-side compaction might expect the rewritten history to spoil earlier reasoning blocks. It does not, and the same holds for thinking clearing and for text that the Claude API inserts by itself. All four are performed by the API, while verification looks at what the client sent. The verification in question is the preserved-thinking prefix check, which asks whether the conversation ahead of each replayed `thinking` block still matches what the block's `signature` recorded.